To someone waiting on a silent batch, a CAD connection that has stalled cannot be told apart from one that is working slowly. The wait can be real: each parameter set takes time to apply and verify, so a run of just a few dozen variants may last minutes. Claude addresses this by reporting progress as it happens instead of staying quiet until the end, following an instruction in design-space-explore, a skill of Anthropic's Claude for Manufacturing plugin.